A Claude Enterprise MCP tunnel passes its tool call test when the proxy logs `200` or `202` at the time of the request. Seeing `401` ahead of sign-in is expected. Any different code for the call, or no log line at all, means tracing where the request failed. The code is your MCP server's response and appears as `status` in the `request completed` line whose `request_host` matches the connector's hostname.